A site-reliability engineer at a ticketing platform runs self-hosted Claude Managed Agents on Kubernetes. She needs to give the server its SMTP password without leaving it in shell history or wiping the other keys in the cluster Secret.

She first runs this command on its own, types the password, and presses Enter:

```bash
IFS= read -rs SMTP_PASSWORD
```

The next command base64-encodes the value as `CMA_MAIL__PASSWORD` and merges it into the `cma-server-keys` Secret, keeping the Secret's other keys:

```bash
[ -n "$SMTP_PASSWORD" ] && printf '{"data":{"CMA_MAIL__PASSWORD":"%s"}}' "$(printf %s "$SMTP_PASSWORD" | base64 | tr -d '\n')" \
 | kubectl -n cma-server patch secret cma-server-keys --type merge --patch-file /dev/stdin
unset SMTP_PASSWORD
```

Success prints `patched`. If her Helm values set `server.secretName`, she uses that Secret name in place of `cma-server-keys`. A server restart follows.